**Q: I'd heard Anthropic's clinical-trial-protocol skill only has sample size templates for means and proportions, nothing for survival-type outcomes. True?**

That's mistaken. Alongside continuous and binary endpoints, the skill in anthropics/life-sciences includes a template in protocol Section 9.2 for time-to-event primary endpoints, used if applicable. It has Claude state the median time in months for the control group (M1) and the treatment group (M2), and the hazard ratio (HR) calculated from those medians. The statistical test is the log-rank test. The template also asks for the accrual period and the follow-up period in months, the number of events required, the calculated sample size per arm and the total enrollment target.